**How to try session resume in Python with the Claude Agent SDK's in-memory store**

A session store is an object to which the Claude Agent SDK mirrors session transcripts, so that a later query can read them back. The quickest way to watch one work is `InMemorySessionStore`, which ships with the SDK for development and testing. Python imports it from `claude_agent_sdk`.

1. Create one store and attach it with `options=ClaudeAgentOptions(session_store=store)`.
2. Watch the message stream for a `ResultMessage` and keep its `session_id`.
3. Put the loop inside try/except, because a single-shot `query()` raises after it yields an error result.
4. Call `query()` again with the same store and `resume=session_id`.

```python
import asyncio
from claude_agent_sdk import (
    ClaudeAgentOptions,
    InMemorySessionStore,
    ResultMessage,
    query,
)

store = InMemorySessionStore()


async def main():
    session_id = None
    try:
        async for message in query(
            prompt="List the Python files under src/",
            options=ClaudeAgentOptions(session_store=store),
        ):
            if isinstance(message, ResultMessage):
                session_id = message.session_id
    except Exception as error:
        print(f"Session ended with an error: {error}")

    async for message in query(
        prompt="Summarize what those files do",
        options=ClaudeAgentOptions(session_store=store, resume=session_id),
    ):
        if isinstance(message, ResultMessage) and message.subtype == "success":
            print(message.result)


asyncio.run(main())
```

On the second call, the SDK loads the transcript from the store instead of the local filesystem. The prompt says only "those files", yet the agent prints a summary of the files it listed earlier, because it has full context from the first call.

The except branch covers two different situations. When the failure was an error result, the loop stored `session_id` before the exception arrived. A connection or process failure yields no result message, so `session_id` is still `None` afterward.